Whichever identity claim you pick to authorize an Azure workload for the Claude API, one match is never optional. Take the GUID that serves as the client ID of the audience app registration in Microsoft Entra ID, the value called `<APP_ID>`. A v2.0 Entra token carries it as `aud`, and the Anthropic federation rule has to repeat it with no difference at all. The place for it in the rule is the `audience` field.